**Q: Which kinds of apps did Anthropic expect to gain most once cached tokens stopped eating into Claude 3.7 Sonnet's input rate limit?**

Applications that need a lot of context and high throughput at the same time. In March 2025, Anthropic made the Input Tokens Per Minute (ITPM) limit cache-aware for Claude 3.7 Sonnet on the Anthropic API, meaning prompt cache read tokens no longer counted against it. Anthropic said this made Claude 3.7 Sonnet particularly powerful for such workloads and gave three examples: document analysis platforms that need to keep large knowledge bases in context, coding assistants that reference extensive codebases, and customer support systems that draw on detailed product documentation.